**Worked example: one student message moving through MagicSchool's moderation layer**

Suppose a student is using a study tool on MagicSchool, the K-12 AI platform, and types a message that hints at distress. The steps below follow the description given by Keanon O'Keefe, MagicSchool's Senior Product Manager for AI Trust, Safety, and Quality, in a Q&A with Anthropic.

1. **The student writes in a familiar tool.** MagicSchool uses Claude to power student-facing experiences such as tutoring tools, study tools and chatbots. The moderation layer sits within that existing interface, supplying better signals and responses for crisis, so the student has not opened a separate tool.

2. **The text goes to the judge.** While the student works, the message is moderated in real time. MagicSchool sends its text through the API to an LLM Judge, a language model that evaluates the message. The judge is Claude Haiku 4.5, prompted to look specifically for indicators of self-harm or mental distress. O'Keefe said MagicSchool started using it because the off-the-shelf solutions it had struggled with the nuance and complex language in such messages.

3. **A flag alerts the teacher.** If the Haiku 4.5 judge or another of MagicSchool's moderation tools flags the message, the teacher is alerted immediately with an in-app alert. Email notification is under the control of site or district admins.

4. **The student gets a response.** MagicSchool's separate Claude-powered student AI tools reply directly to the student, and that reply may include relevant resources or recommendations as appropriate.

5. **The district takes over.** What happens next varies, because each district is governed by its own policies and protocols.